Overnight, a veterinary clinic's Go service asks Claude to condense long visit histories, and during the day it answers short front-desk questions. The developer wants one default time limit, plus a longer one for the overnight jobs, and has been building a second client just for that.

The Anthropic Go SDK makes the second client unnecessary. It follows the functional options pattern: each function in the `option` package (`github.com/anthropics/anthropic-sdk-go/v2/option`) returns a `RequestOption`, a closure that mutates a `RequestConfig`. Options handed to `anthropic.NewClient()` apply to every request, and options can also be handed to one call such as `client.Messages.New()`.

```go
client := anthropic.NewClient(
	option.WithRequestTimeout(20*time.Second),
)

// params is an anthropic.MessageNewParams value
message, err := client.Messages.New(context.TODO(), params,
	option.WithRequestTimeout(5*time.Minute),
)
```

`option.WithRequestTimeout()` sets the per-retry timeout and is accepted in both places.